**Bash and text editor under prompt caching**

Bash and the text editor are both standard client tools on the Claude API. Neither has a special caching interaction, so a request that uses prompt caching takes on no additional considerations by including one or both. They differ in this respect from web search, where enabling or disabling the tool invalidates the system and messages caches. Only the general invalidation rules apply: changing `tool_choice`, for example, invalidates the messages cache, and modifying tool definitions invalidates the entire cache.